**Where the stored version lives and where the copy lives**

Hosting tool execution yourself in Claude Managed Agents (beta) raises a storage question: does the material an agent works from move to your servers too? Only a per-session copy does. When the environment worker, the process on your infrastructure that serves the queue, picks up a session, it pulls that material down so the self-hosted sandbox has it during the session, and storage stays with Anthropic. The two kinds of resource handled this way are the agent's skills and the session's memory stores.